On a company help desk, a technician collects screenshots from colleagues whose Claude Code plugins were overruled on a permission decision. Some messages quote a rule and some do not, and one blames something called `audit+easy`, which nobody installed under that name.

These notices come from `sec-default`, the built-in mod that holds a permission verdict over a person's plugin, and each notice has one of eight kinds: `deny rule`, `ask rule`, `<event> hook's ask`, `<key> setting's ask`, `<plugin>'s ask`, `ask cap`, `permission prompt` and `refusal`. A `permission prompt` is an ask that names nothing, and a `refusal` is a deny that names no rule. Only the two rule kinds, `deny rule` and `ask rule`, carry the words `in your settings` and a rule.

The joined name has a separate cause: plugins that the engine ran as one batch are named together, as the engine names them.